**How to prepare openshell-policy for OpenShell 0.1.2's docker driver**

These steps follow what the openshell-policy reference (anthropics/claude-quickstarts) found when it ran Claude Managed Agents sandboxes end to end on NVIDIA OpenShell 0.1.2, using Docker Desktop on Apple silicon.

1. **Use the containerized gateway and ops container.** Every sandbox consists of two containers. The workload runs non-root with no capabilities and `network_mode=none`. The supervisor runs as `nobody` on a read-only root with host networking and dials the gateway on the Docker host's loopback. Under Docker Desktop that loopback is the Linux VM's, out of the Mac's reach, which is the reason for `stack/openshell/` and `scripts/ops`.

2. **Name the image in full.** A bare name, as in `--from shs-openshell-policy`, is resolved against OpenShell's community registry and fails. The image is:

```
localhost/shs-openshell-policy:latest
```

3. **Supply the client certificate if gateway TLS is on.** The docker driver then needs `guest_tls_ca`, `guest_tls_cert` and `guest_tls_key`, which give each supervisor the certificate it presents.

4. **Keep the policy advisor guide in the image.** The supervisor installs `/etc/openshell/skills/policy_advisor.md` into its own root filesystem, not the workload's. In the reference's runs without the guide, the agent found `policy.local` but would not guess its API. The sandbox image carries 0.1.2's copy in `sandbox/openshell-skills/`; update that copy whenever you update OpenShell.

5. **Collect audit events from the gateway.** Turning on `ocsf_json_enabled` left nothing on disk, since the supervisor could not create `/var/log/openshell-ocsf.*.log` on its read-only root and the workload could not create it either. The reference's audit collector reads the gateway's event stream instead.